# Code Review: A Server's Handler for `notifications/cancelled`

These comments review a Model Context Protocol (MCP) server against specification version 2026-07-28. The handler receives client messages like this one:

```json
{
  "jsonrpc": "2.0",
  "method": "notifications/cancelled",
  "params": { "requestId": "123" }
}
```

**1. The handler halts the work, then replies to request 123 anyway.** Remove the reply. A server receiving a cancellation SHOULD stop processing the request, free the resources associated with it, and send no response for it. Halting is correct here, but the request's resources are never released, so add that step too.

**2. An unrecognized `requestId` is treated as a failure.** Invalid cancellation notifications SHOULD be ignored. That covers unknown request IDs, requests that have already completed, and malformed notifications. Ignoring them preserves the "fire and forget" nature of notifications and leaves room for race conditions in asynchronous communication.

**3. Some operations skip cancellation because they cannot be interrupted.** This is acceptable. A server MAY ignore a cancellation when the request cannot be cancelled, as it may when the request is unknown or its processing has finished.

**4. The server sends its own `notifications/cancelled` when it abandons an ordinary request.** This blocks approval. Servers MUST NOT send the notification for anything other than ending a subscription stream.

**5. Subscription teardown is silent.** This also blocks approval. On tearing down a subscription stream, the server MUST send `notifications/cancelled` referencing the ID of the `subscriptions/listen` request for that stream.